Soil-moisture readings from an orchard go to Claude each morning for an irrigation note. The farm's Python script sends raw HTTP requests, and the developer wants the complete list of headers for a request that also ties into the farm's OpenTelemetry traces.

A traced raw request to the Claude API starts with three headers written by hand, and a fourth is added by code:

```python
import os

from opentelemetry.trace.propagation.tracecontext import TraceContextTextMapPropagator

headers = {
    "x-api-key": os.environ["ANTHROPIC_API_KEY"],
    "anthropic-version": "2026-10-21",
    "content-type": "application/json",
}
TraceContextTextMapPropagator().inject(headers)  # adds traceparent for the active span
```

`x-api-key` is read from the `ANTHROPIC_API_KEY` environment variable, `anthropic-version` is `2026-10-21`, and `content-type` is `application/json`. The `inject` call puts `traceparent` into the same dict. That header carries the trace context of the active span, the operation the script is recording at that moment, and connects the API span to the farm's trace. This approach is for raw HTTP or clients other than the Anthropic SDK.